# Troubleshooting: Claude Code exits because the default model is blocked

**Symptom.** A Claude Code session set to start on the Default model option quits at startup with a line beginning `Claude Code can't start`.

**Cause.** Managed settings, the settings your organization deploys for Claude Code, block the model that Default resolves to, and they also block every model Default could step down to. Claude Code exits in that situation and does not run a blocked model. The wording tells you which setting is responsible.

A `deniedModels` list produces a message like this:

```text
Claude Code can't start: your organization's managed settings block the default model (claude-opus-5-5) in "deniedModels", and none of the models they allow can be used as the default instead. Ask your administrator to update "deniedModels" or "availableModels".
```

An `availableModels` list that leaves the default model out, with `availableModelsMatch` set to `"exact"`, produces one like this:

```text
Claude Code can't start: your organization allows only the models listed in "availableModels", and none of them can be used as the default model (claude-opus-5-5 isn't listed). Ask your administrator to update "availableModels".
```

**Fix for administrators.** Put a model that your users can run into `availableModels`, or narrow the `deniedModels` entries that are blocking every fallback.

**Fix for everyone else.** Forward the message to your administrator. Editing your own settings files won't help, because they can't widen a managed `availableModels` or `deniedModels` list.